**`/status` and ignored `allowed-tools` in Claude Code**

`/status` is the Claude Code command that shows which skills have had their tool pre-approval disregarded. When an organization sets `allowManagedPermissionRulesOnly` in managed settings, Claude Code ignores `allowed-tools` in project and personal skills (v2.1.282 or later) and in certain other sources. Running `/status` then lists each skill whose `allowed-tools` has been ignored so far in the session.